Protocol deviation, as defined by the clinical-trial-protocol skill in Anthropic's life-sciences repository, means "Any departure from protocol procedures, inclusion/exclusion criteria, or good clinical practice." The definition names three things a study can stray from: the procedures the protocol lays out, the criteria that decide who may or may not take part, and good clinical practice (GCP). The skill uses it to open Section 10.10 of the protocols it generates.